**Design note: why the MCP project defined a contributor ladder**

SEP-2148 (MCP Contributor Ladder, created 2026-01-15) gave the Model Context Protocol (MCP) project a formal structure of roles, responsibilities and advancement criteria, running from first-time contributor through Core Maintainer, the role with final decision authority. The structure shows community members how their involvement and influence can grow.

**Problem.** Absent such a ladder, advancement is decided ad-hoc, may be inconsistent, and is opaque to the community. The design answers five needs: contributor development, trust building, organizational diversity, scalability and recognition.

**Organizational diversity.** Several organizations contribute to MCP. The project therefore needs mechanisms that prevent organizational capture while still welcoming participation from outside Anthropic. One guiding principle, Alignment With MCP Goals, asks individuals to demonstrate commitment to MCP that goes beyond what their employer wants.

**Scalability.** Core Maintainers have limited bandwidth. The design delegates authority to Maintainers and to Working Group and Interest Group Leads, using clear scope definitions so the project can scale.

**Trust.** Merge rights and similar high privileges are earned over time. The Earned Trust principle ties advancement to meaningful contributions, good judgment and sustained engagement instead of tenure alone. The remaining two principles are Multiple Growth Pathways and Transparency, the latter calling for explicit and consistently applied criteria.

**Related design.** How Working Groups and Interest Groups operate is defined in the companion SEP-2149, "MCP Group Governance and Charter Template". The two connect in both directions: group leaders must be Members on the ladder, and participating in a group is a recognized route to advancement.